**If a vendor runs the login stack**

Hosting by a vendor doesn't prevent a connector from using the beta sign-up with Claude, and it doesn't remove any obligation either: the developer still has to control both the login page and the authorization endpoint. The developer also needs somewhere for a person to agree that an OAuth client such as Claude may reach their account in the developer's application. That consent page is called the permission screen, and connector sign-up requires one.